**Can the Claude for Manufacturing plugin tell me which machines are hurting us most, or does it only handle one breakdown at a time?**

It can rank your whole fleet. The breakdown-diagnosis skill in Anthropic's Claude for Manufacturing plugin, found in the GitHub repository anthropics/claude-plugins-official, has a batch mode as its Step 9. Batch mode runs across all assets instead of one incident and produces a "bad actor ranking," ordered by both total downtime minutes and failure frequency. That answers a different question from "what is wrong with this machine right now," which is why the skill makes it a mode rather than a separate report. The details of the batch ranking are in the skill's file `reference/bad-actor-mode.md`.